Render, a plugin in the Claude marketplace on claude.com, bundles five kinds of components. It includes skills, an agent, slash commands, a hook that validates render.yaml, and the Render MCP (Model Context Protocol) server, which comes preconfigured over OAuth. The plugin's listed purpose is deploying, debugging and monitoring applications on Render.